`client.beta.messages.create(...)` in the Anthropic Python SDK accepts a `context_management` argument for context editing, the Claude API beta feature that clears older conversation content on the server. The call below uses both strategies. Thinking block clearing, which must be listed first, keeps thinking from the last 2 assistant turns. Tool result clearing starts above 50,000 input tokens and keeps 5 tool uses.

```python
client = anthropic.Anthropic()

response = client.beta.messages.create(
    model="claude-opus-5-6",
    max_tokens=16000,
    messages=[
        {
            "role": "user",
            "content": "Search for the latest developments in quantum error correction and summarize the key breakthroughs.",
        }
    ],
    tools=[{"type": "web_search_20250305", "name": "web_search", "max_uses": 5}],
    betas=["context-management-2025-06-27"],
    context_management={
        "edits": [
            {
                "type": "clear_thinking_20251015",
                "keep": {"type": "thinking_turns", "value": 2},
            },
            {
                "type": "clear_tool_uses_20250919",
                "trigger": {"type": "input_tokens", "value": 50000},
                "keep": {"type": "tool_uses", "value": 5},
            },
        ]
    },
)
```